**Q: I'm writing a parser for claude.com/.well-known/sail. Is the format specified anywhere, and is it stable?**

The technical details are in draft-kelley-webbotauth-sail-00, which covers the publication format and the considerations around using it. It is not yet a standard, so it may evolve over time, and a parser written today may need updates later. The file at https://claude.com/.well-known/sail is where Anthropic publishes, under Claude-Agent, the IP addresses used by Anthropic-hosted browsers. Some Claude products, including Claude Duet, use those browsers to complete tasks at a user's direction. The addresses themselves may also change, which is why Anthropic recommends updating rules from the file automatically.